**After a left-out response: replace the running block, keep the rest**

A left-out response is one you omit from `messages`, such as an empty one. With async tools on the Claude Messages API, a new result then joins your last `user` message, whose other blocks stay unchanged. That includes the answer to a wait call, which records how that wait ended. If Claude replied with nothing to job 12's first running result and the job finishes, the final result alone takes the running block's place:

```json
{ "type": "tool_result", "tool_use_id": "toolu_01", "content": "Job 12: 227 passed, 1 failed: test_login" }
```

Requests that send `thread` have limits to check before editing an earlier message.